A product manager at a logistics firm wants to know what kinds of things her engineers could build inside Zoom's chat before she writes a roadmap. She asks for a rough map, not a list of endpoints.

The `build-zoom-team-chat-app` skill offers one. It is a reference skill in the partner-built Zoom plugin of Anthropic's knowledge-work-plugins repository, and it sorts common Zoom Team Chat use cases into four categories: notifications, workflows, integrations and automation.

Each category has four examples. Server monitoring alerts fall under notifications, approval requests under workflows, LLM-powered assistants under integrations, and scheduled messages under automation. The manager can place each of her ideas under one of the four headings and then have the engineers decide whether it should send messages as a real user (the Team Chat API) or as a bot (the Chatbot API), since the skill warns that these two types are not interchangeable.